A session transcript in Anthropic's Compliance API is a record limited to user prompts, assistant responses, and tool activity. Thinking blocks are not part of it, and neither are images or any other binary content. For local sessions, the ones on users' machines, the transcript marks the gap: a placeholder `text` block appears at the point where binary content was left out.